**Worked example: a client review with the BlackRock Advisor Center connector**

Suppose a financial advisor is preparing for a client meeting and has added BlackRock Advisor Center, a portfolio analytics connector from the Claude marketplace, to Claude. The prompts below are ones that the connector's listing suggests.

*Looking for triggers.* The listing says the connector can identify triggers, and it names excess cash, concentrated stock, fund concentration, and unintended exposures as examples. The advisor begins with concentration by asking, "Is this portfolio too concentrated in any single stock or sector?" Cash comes next: "Is this portfolio holding too much cash, and what if I put it to work?"

*Applying stress.* The advisor then wants to know how the portfolio might behave in bad conditions. According to the listing, the connector can run a stress test on either a historical scenario or a hypothetical one, and it shows which positions drive the outcome. The advisor types, "Stress test this portfolio against a 20% market drop" and follows with "How would this portfolio hold up in a recession or if rates rise?"

*Deciding what to do.* At each stage the advisor chose the question and brought the knowledge of the client, which matches the listing's statement that all analysis is advisor driven. The connector's part is to supply objective portfolio insights and analytics. If the review turns up a concentrated stock, the connector will not recommend a trade or place one, and the listing states that it does not provide investment advice.